Priyanka maintains business applications at a manufacturing company that runs on SAP. Her backlog holds two kinds of requests: new screens that have to be built from nothing, and existing screens that need changes. She already works with an AI coding assistant and wants to know whether it can help with both.

The SAP Fiori MCP Server addresses this need. It is a connector listed in the Claude marketplace, and its listing describes its purpose this way: "Generate and adapt SAP Fiori elements applications with AI coding assistants." The two verbs match her two kinds of work, since generating covers the new applications and adapting covers changes to them. The stated scope is SAP Fiori elements applications.

To start, Priyanka opens the listing at https://claude.com/marketplace/plugins/sap-fiori-mcp-server-connector and selects "Add to Claude", a link that opens in a new tab.